Tracking an AI system under the EU AI Act means storing what it is, how it was classified and when to look at it again. The fields `id`, `name`, `owner`, `description`, `status` and `eu_nexus` describe the system; `role`, `role_basis`, `tier` and `tier_basis` hold the classification; `obligations_assessed` and `obligations_note` concern obligations; and `next_review`, `review_trigger`, `created` and `updated` handle review and dates. This is the record format of the ai-governance-legal plugin's `/ai-inventory` skill, a YAML entry listed under `systems:`.

```yaml
    next_review: "2026-08-01"
    review_trigger: "on substantial modification or annually"
```